A status table first, then a summary under the headings **Recommended change**, **Versus baseline**, **Why trust this** and **What else was tried**: this is the layout a user meets after `/claude-api hillclimb` finishes improving a Claude-powered app against its eval. The table holds the final status and keeps its place above the four-part executive summary. Both are found in `narrative.md`, which is rewritten one last time into this shape.